**Our Ed25519 signing key sits in Google KMS, so there's no key.pem on my laptop. How do I log in to the MCP Registry over DNS?**

Use the `google-kms` subcommand of `mcp-publisher login dns` and identify the key by its resource path instead of passing a private key:

```bash
mcp-publisher login dns google-kms --domain="${MY_DOMAIN}" --resource="projects/${MY_PROJECT}/locations/global/keyRings/${MY_KEYRING}/cryptoKeys/${MY_KEY_NAME}/cryptoKeyVersions/1"
```

Fill in your domain, Google Cloud project, keyring and key name; the path ends in `cryptoKeyVersions/1`. Run it once the TXT record has propagated at the apex of your domain, which can take several minutes after you add it. The tool signs through Application Default Credentials, which you enable with `gcloud auth application-default login`. The official MCP Registry remains in preview.